**A Verified plugin in the Claude settings category**

The Claude settings category of the Claude marketplace includes a plugin that ships with a hook named `register.tsx`. That plugin carries the Verified developer tier, which means Anthropic has verified the identity of its developer. It provides thirty-eight animated backdrops behind the chat in the Claude desktop app, and its name is Theme Examples.